`budget`, the spending cap of a Claude Managed Agents session, follows an asymmetric rule. If it is present in the create request, a later session update may change it or remove it. If the create request omits it, no update can introduce one, and that session stays without a cap. The object has the shape `{type: "limit", max_list_cost: {amount, currency}}`, with `amount` given in cents, so `"500"` stands for $5.